**The Remote Control switch and `/remote-control`**

The **Remote Control** switch and the `/remote-control` command each turn on Remote Control for one local or SSH session in the Claude Desktop Code tab. Remote Control makes the session appear at claude.ai/code and in the Claude apps on devices signed in to your claude.ai account. Type the command in that session's prompt box:

```
/remote-control
```

To see whether a session is connected, check the **Remote Control** switch in the **Environment** card of its session details panel.